The `event` field of a rule in Anthropic's hookify plugin says what triggers the rule, and five event types are supported:

- `bash` triggers on Bash tool commands.
- `file` triggers on the Edit, Write and MultiEdit tools.
- `stop` triggers when Claude wants to stop, which serves completion checks.
- `prompt` triggers on user prompt submission.
- `all` triggers on all events.